**Where the words are, and where the tool request is**

Prose from the agent and requests to run a developer-defined tool reach a Python client of Claude Managed Agents in separate places. For prose, walk `event.content`, keep the blocks of type `"text"`, and read `block.text`; the event carrying them is `agent.message`. For a tool request, take the tool from `event.name` and its arguments from `event.input`, and let `evaluated_permission` determine whether to run it; that event is `agent.custom_tool_use`.

```python
if event.type == "agent.message":
    words = "".join(b.text for b in event.content if b.type == "text")
elif event.type == "agent.custom_tool_use":
    request = (event.name, event.input, event.evaluated_permission)
```